Adjusting Claude's weights and parameters with your own training examples cannot be done on just any platform that serves the model. A litigation support team that wants this kind of customization, which is called fine-tuning, currently has one option, and that option is Amazon Bedrock. For more on the feature, read the AWS launch blog, found at https://aws.amazon.com/blogs/machine-learning/fine-tune-anthropics-claude-3-haiku-in-amazon-bedrock-to-boost-model-accuracy-and-quality/.